**Q: Our org restricts which apps can access Google data. What exactly should I ask our Google admin to allow for Claude Desktop's in-app Google sign-in?**

Ask them to allow the OAuth client you created for the sign-in. In the Google Admin console, that's under **Security > Access and data control > API controls**. Have them choose **Specific Google data** with the four scopes that Claude Desktop requests by default:

```
openid
email
profile
https://www.googleapis.com/auth/claude.api
```

This step applies when Claude Desktop on 3P (set up for third-party inference) uses in-app Google sign-in to reach Claude Models on Google Cloud (Anthropic managed), which requires version 19.28495.1 or later. It is needed only if your organization restricts which apps can access Google data.